**Usage credits and custom Claude for Android widgets**

Usage credits, if they're on, pay for custom Claude for Android widget activity past the plan's limit: new widgets, changes, answers, scheduled task runs, and safety checks. This happens even while the app is closed, and auto-reload, if turned on, can buy more credits. To stop it, open the widget's page in the Claude app and delete the widget, or turn off usage credits. Deleting the widget usually stops its task too; if it doesn't, delete the task under Scheduled. Custom widgets are in beta on the Pro, Max, and Ultra plans.